**Claude Enterprise only supports one cloud's KMS, right?**

*I had it in my head that the chat product was pickier than the API product about where an encryption key is stored. We run both.*

They accept the same three services. For customer-managed encryption keys (CMEK), the feature in which Anthropic encrypts certain stored data with a key you hold, both Claude Platform and Claude Enterprise work with AWS KMS, Google Cloud KMS, and Azure Key Vault. Pick the service that will hold your key and follow the setup for it.

The two products do differ elsewhere. What the key encrypts depends on the product, and so does the role needed for setup. Also, don't confuse Claude Platform with Claude Platform on AWS, which uses AWS KMS and has separate setup instructions.